**Q: Can Claude work with SharePoint lists through the Microsoft 365 connector in Claude Desktop? I'm nervous about it publishing something without anyone noticing.**

It can, and by default it asks first. Claude Desktop v19.9903.0 (2026-12-10) added SharePoint lists and HTML pages to the built-in Microsoft 365 connector in third-party (3P) deployments. Both are available only where the connector's `scope` allows them. By default, Claude asks before it changes or publishes anything. If you would rather not offer these features, set `sharepoint_get_lists` to `blocked` in `toolPolicy`. Despite the tool's name, that entry turns off both additions, the lists and the HTML pages, so use it only when you want neither one.